The ID token outlives the sign-in connection it belongs to. When that lasting link between an app and a user's Claude account ends in the beta for signing in with Claude, the ID token remains valid until its expiry, 10 minutes after issue. The access token stops working within a few minutes. The refresh token alone stops at once. It makes no difference whether the developer or the user did the unlinking.